Claude Code Action's FAQ tells users to monitor Claude's token usage, and the reason it gives is to avoid hitting API limits. This is the fifth of six best practices listed in `docs/faq.md` of the anthropics/claude-code-action repository. The action itself is a general-purpose Claude Code action for GitHub pull requests and issues that answers questions and implements code changes.